# Design note: what reaches `canUseTool` in the Claude Agent SDK for TypeScript

Our host asks a person to approve tool calls through `canUseTool`, the permission callback of the Claude Agent SDK for TypeScript. Releases 0.3.323 to 0.3.326 changed which calls need a decision and what the callback receives.

**Sandboxed Bash.** Running inside the sandbox stopped being enough for automatic approval in 0.3.325. That release changed the `sandbox` option so that sandboxed Bash commands are auto-approved only when `autoAllowBashIfSandboxed: true` is set. We leave it unset, so the dialog must be ready for shell commands.

**Read-only git.** Version 0.3.325 also narrowed auto-approval for read-only git commands. When the repository is not the working directory's, not an additional directory's and not a trusted one, the command goes through the permission flow.

**Errors after a hook allows a call.** A `PreToolUse` hook may allow a call whose permission check then fails with an error. Version 0.3.323 routed that call to `canUseTool`, and refused it when no callback exists. Our callback may therefore be asked about a call that our own hook already allowed, and it should not treat that as a bug.

**What to display.** Version 0.3.326 improved how secrets are masked in the `description` passed to `canUseTool`. The `input` was left unchanged, so the improvement does not extend to it.

**Decisions.**

1. The dialog shows `description` as its text.
2. Raw `input` is used for our own checks and is not written to logs.
3. Every session registers `canUseTool`, so that errored checks get an answer from the host.